Monday's inbox holds three price requests for an estimator at a machine shop. One is a phone photo of a print with pen marks, another is a 40-line spreadsheet, and the third is a forwarded email chain with the real requirement four messages down. She wants them in a shape she can compare and check.

The customer-inquiry-intake skill in Anthropic's Claude for Manufacturing plugin is written for this. It reads a customer RFQ (a request for a quote) in whatever form it arrived: a PDF drawing package, a spreadsheet, a portal export, a phone photo of a marked-up print or a forwarded thread. It pulls the specifications, quantities and dates into one consistent intake form. Every field on that form is traceable to the file and page it came from, so she can verify a value without re-reading the whole package.